**Two kinds of streaming in the Agent SDK**

A developer who wants Claude's words to show up on screen as they are produced is asking about the output side of the Claude Agent SDK, which is the topic of streaming responses in real time. A developer who wants to send several messages into one running session is asking about the opposite side. The messages going from the application to Claude are what streaming input covers.